Searching a podcast show-notes tool for the word "thinking" turns up no filter at all, so its author concludes that reasoning blocks are passed along intact. The save routine does contain a generic rule that ignores any block whose text is an empty string.

That rule is a filter. On Claude Mythos 5.2, a model with preserved thinking, the `thinking` text of a block is empty by default and the `signature` carries the reasoning. A blank-looking block from the Claude API is normal and must be replayed. A serializer that skips it has the same effect as code that explicitly removes `thinking` or `redacted_thinking` blocks.

The author's review should therefore cover generic cleanup logic as well as type-based filters, and confirm that blocks with empty text survive the trip through storage and back into the next request.